**Q: A colleague told me Zendesk MCP Bridge for Claude only touches tickets and has nothing for help center articles. True?**

Your colleague is mistaken. Although the plugin's description in the Claude marketplace centers on tickets, its tool list includes seven help center tools, each prefixed `C_helpcenter_`:

```
C_helpcenter_createArticle
C_helpcenter_listArticles
C_helpcenter_listCategories
C_helpcenter_listSections
C_helpcenter_showArticle
C_helpcenter_updateArticle
C_helpcenter_updateTranslation
```

Judging by the names, three of them list content (articles, categories and sections), one shows an article, one creates an article, and two make updates, to an article and to a translation. Using the Zendesk MCP Bridge plugin requires enrollment in the Zendesk Bridge Open EAP.